`SLASH_COMMAND_TOOL_CHAR_BUDGET` is a Claude Code environment variable that overrides the character budget for skill metadata shown to the Skill tool. Without an override, that budget scales dynamically at 1% of the context window, and its fallback is 8,000 characters. Although the name mentions slash commands, it is a legacy name that Claude Code keeps for backwards compatibility, and the setting concerns skill metadata.